The feature-risk-assessment skill in Anthropic's Product Counsel plugin (`product-legal`) treats its regulatory landscape part as conditional: it goes into the assessment only if a regulator is actively interested in the space. When included, it identifies the regulator and what that body has recently said or done, considers how the feature would look to it, and asks whether the company would rather the regulator hear about the feature from the company or from a headline.